Claude for Enterprise builds on what Claude for Teams offers to organizations using Claude Code and adds three capabilities: domain capture, role-based permissions, and the compliance API. It is best for larger organizations that have security and compliance requirements, whereas Claude for Teams is the self-service plan best suited to smaller teams.